**Working folder for call theme extraction in Claude Cowork**

The working folder is a single folder on the user's machine that Claude Cowork is pointed at. For call theme extraction it holds the transcript exports, any prior themes brief and a theme taxonomy if one exists. Cowork reads every transcript in place, in one pass, and saves the themes brief into that same folder. An example is `Calls / 2026-Q1`, containing files such as `northwind-2026-01-14.txt` and `themes-taxonomy.docx`.